**Q: In the single-agent-loop-kit example run the returns subagent was folded first, so I assumed that's what the default ordering picks. Is it?**

No, that order was a human choice. In the support-desk example run of 2026-10-08 in Anthropic's single-agent-loop-kit repository, the person running the audit asked for the returns fold (moving the `returns` subagent's work into the main agent) to go first, as variant `v1`. The plan notes that its worklist order is therefore the person's and not the default. The default rule puts merges first, then folds, then as-tool changes, and it would have started with the orders+shipping merge. In the person's order, orders and shipping came second, as `v2`.